An organization deciding how Claude should reach websites during Claude Cowork tasks has four possible setups: no browser at all, Claude's own browser inside the Claude Desktop app, each person's Chrome browser, or both at once. Claude's own browser is called the built-in browser, and access to a person's Chrome comes from the Claude in Chrome extension. The controls for making this choice are the Cowork browser controls, offered on Team and Enterprise plans.